Some functions on a Model Context Protocol (MCP) server are invoked at Claude's discretion. The model makes the choice to call them, and the output goes to Claude, which applies it directly to the job it is working on. A function with that control pattern is an MCP tool, one of the protocol's three core primitives and the one described as model-controlled.